An admin wondering whether a connector's new interactive features will reach their organization should check whether all of that connector's tools are already allowed. If they are, the features show up as the rollout proceeds. Limiting which of a connector's tools are available works just as it did previously. These terms apply to the expanded interactive connectors in Claude that Anthropic announced on November 10, 2026.